`networking` is the object inside `config` that sets the network access of a cloud environment in Claude Managed Agents (beta `managed-agents-2026-04-01`). It can use the type `"limited"` with `allow_package_managers` and `allow_mcp_servers` both set to true. Adding an `allowed_hosts` array permits the particular hosts listed there.

```json
"networking": {
  "type": "limited",
  "allow_package_managers": true,
  "allow_mcp_servers": true,
  "allowed_hosts": ["api.example.com"]
}
```